**How does someone stuck in a breakout room ask the host for help, using the Zoom Windows Meeting SDK?**

The call is `RequestForHelp()` on `IBOAttendee`, the Attendee role interface for regular participants, and it returns a bool. The Zoom plugin's breakout rooms example adds a guard: it sends the request only when `IsHostInThisBO()` is false, meaning the host is not already in that room. If the host is there, it logs a message and returns.

```cpp
void RequestHelpFromHost(IBOAttendee* attendee) {
    if (!attendee) return;

    if (attendee->IsHostInThisBO()) {
        std::cout << "[BO] Host is already in this room" << std::endl;
        return;
    }

    bool success = attendee->RequestForHelp();
    std::cout << "[BO] Help request: " << (success ? "sent" : "FAILED") << std::endl;
}
```